A museum's exhibit-layout MCP App renders cleanly in Claude and throws no exception, yet Claude ignores every request to move a display case. Kwame, the developer, needs a list of suspects.

The move action is an app tool, a tool registered in a view (one rendered instance of the app's UI). When Claude doesn't use one, there are four causes to check:

- The change was requested in the message that opened the app. Ask in a second message.
- The `inputSchema` passed to `app.registerTool` is a plain object, not a schema object.
- The view exceeds an app tool limit, such as 64 tools per view, or Claude can't reach it, for example because it comes from a local server or isn't loaded.
- The organization or conversation doesn't have app tools.

If the first three are ruled out, access may be missing, so Kwame keeps the app working without app tools.